**Q: I'm writing a Claude Code mod that hooks `turn.step`. How can it see tool calls that the API ran on its own, like the advisor?**

Read `serverToolUses` on the hook's result. Claude Code 2.1.290 added this field to the result of a mod's `turn.step` hook, and it lists the tool calls that the API ran itself, which the changelog identifies as the advisor. Every entry in `serverToolUses` carries five pieces of information about one call: its id, its name, its input, its start and its end. With those, a mod can tell which call ran, what it was given, and when it began and finished. The field arrived in version 2.1.290 of Claude Code, Anthropic's agentic coding tool.